Readers of a public-domain novel app ask things like "when does the captain first appear?" The developer stores each chapter as a string and currently searches it for Claude's quoted words to decide what to underline. The search breaks when a phrase occurs twice.

The citations feature of the Claude API gives a position directly. Send the chapter as a plain text document with `citations.enabled=true`. The API chunks the content into sentences, and each citation to that document identifies a character index range. The range is 0-indexed, so the chapter's first character is at index 0, and the end index is exclusive. The app underlines from the start index up to, but not including, the end index.

This format is specific to plain text. PDF citations give 1-indexed page ranges, and custom content citations give 0-indexed content block ranges.